A connector in Claude gives Claude access to a tool that a team already uses, with HubSpot as one example. With the connector added, Claude can look up channel numbers itself, so nobody needs to export the data and upload it first. Access runs through the user's own account: inside each connected tool, Claude has the same access as the person who connected it.